# Briefing: Failure Domains in the Zoom Plugin's macOS Lifecycle Workflow

**What the document is.** The macOS Lifecycle Workflow is a reference inside the Meeting SDK skill of the Zoom plugin, a Claude plugin found at `partner-built/zoom-plugin` in Anthropic's knowledge-work-plugins GitHub repository. The plugin's README says that it helps choose the right Zoom surface, shape implementations, debug failures and route into the right Zoom references. The macOS reference describes a six-step core sequence for an app built on the Zoom Meeting SDK (software development kit) and lists four failure domains, or categories of fault.

**The four domains.** The reference words them as follows:

- "Auth/signature mismatch."
- "Join/start parameter mismatch."
- "Delegate/controller ordering issues in custom UI mode."
- "Feature-level permission or role mismatch (recording, breakout, webinar)."

**Qualifiers to keep.** Three of the four domains are mismatches, and one is a matter of ordering. The ordering domain carries a condition: it is stated for custom UI (user interface) mode of the Meeting SDK. The permission or role domain is scoped to individual features, and the features named with it are recording, breakout and webinar. The first two domains come with no such qualifier.

**Where the sequence begins and ends.** The six steps that accompany this list open with app startup and SDK initialization. They finish with leave/end handling as step five and with SDK cleanup and process teardown as step six, the last one.